# Worked Example: Styling Ranges of Text in Zoom Meeting Chat

In the Windows Meeting SDK chat example that ships with the partner-built Zoom plugin (in Anthropic's knowledge-work-plugins repository), styles are applied by character position on the message builder, `IChatMsgInfoBuilder`.

Every message there follows one route: obtain the builder from `IMeetingChatController::GetChatMessageBuilder()`, call `SetContent`, `SetReceiver` and `SetMessageType`, call `Build()` for an `IChatMsgInfo*`, and hand it to `SendChatMsgTo`. The controller, builder and built message each get a null check. Styling calls fit after `SetContent` and before `Build()`.

## A link

```cpp
const wchar_t* content = L"Check out this website for more info";
builder->SetContent(content);
builder->SetReceiver(0);
builder->SetMessageType(SDKChatMessageType_To_All);

InsertLinkAttrs linkAttrs;
linkAttrs.insertLinkUrl = L"https://zoom.us";
builder->SetInsertLink(linkAttrs, 10, 22);
```

The URL is stored as a wide string in the `insertLinkUrl` field of an `InsertLinkAttrs` struct. Counting from 0, "Check out " fills positions 0 to 9, and "this website" covers positions 10 to 21. The end argument, 22, is one past the last linked character.

## Bold and italic

```cpp
const wchar_t* content = L"Hello, this is BOLD and this is italic";
builder->SetContent(content);
builder->SetBold(14, 18);
builder->SetItalic(32, 38);
```

The example's comments describe positions as 0-indexed. They pair `SetItalic(32, 38)` with positions 32-37, the word "italic", and `SetBold(14, 18)` with positions 14-17, so the end value is again one beyond the last styled position. The comment says the bold range targets "BOLD", although a 0-indexed count of this string puts those four letters at 15 to 18.